**Q: I run a scheduled Claude task that posts to Teams overnight. How does the tool's permission setting affect it when nobody is around to click approve?**

The setting on the Microsoft 365 connector tool matters a great deal here. With Always allow, Claude may use the tool without asking anyone first. That includes "Automatically approve" mode and some scheduled tasks, such as a cloud scheduled task set to "Automatically approve" or a Claude Code routine. A message could therefore go out without anyone confirming it.

Always ask behaves differently for unattended work. Scheduled tasks in the cloud may wait for approval, or they may finish without using the tools that are on Always ask.